Planned maintenance will take all of a laundromat chain's self-hosted Claude Managed Agents servers offline from 10:50 p.m. to 1:20 a.m. An hourly agent logs machine usage on the hour, and the developer expects the missed runs to pile up and replay afterward.

They won't. When every server is down, self-hosted Claude Managed Agents starts only the latest missed run of a scheduled deployment after the outage, and only if that run is less than an hour late. Here the 1 a.m. run is 20 minutes late, so it starts, while the 11 p.m. and midnight runs are skipped.

To see which runs were dropped, the developer searches the server's log for `skipped a deployment's scheduled runs`.